**Q: Two things since we switched to Claude Desktop on our cloud provider: I can't find how to send a teammate a chat link, and my overnight scheduled task didn't run. What changed?**

In Claude Desktop on 3P (Claude Desktop on a third-party provider), users can't share chats or projects with each other. Share the output file instead of a link to the chat or project.

For the scheduled task, check whether your computer was off or asleep. Sessions are local, so the device must be awake to run long processes and scheduled tasks. Keep the computer on and awake while a task runs.